# Questions and Answers: Graphite Reviewer and Its Users

**What is Graphite Reviewer?**
It is the AI code reviewer of Graphite, an end-to-end developer platform. Powered by Claude, it catches bugs and suggests fixes in pull requests, the proposed code changes that teams submit for review.

**Who uses Graphite?**
Anthropic's customer case study lists engineering teams at companies like Snowflake, Asana and Ramp. It also quotes people from Ramp, Notion and The Browser Company.

**Which kinds of problems does it comment on?**
The focus is objective bugs rather than subjective suggestions. Examples are security vulnerabilities, logic inconsistencies, copy-paste mistakes, errors in the ordering of function parameters, and violations of best practice.

**Do customers find the comments useful?**
Ben Kraft of Notion said, "Graphite Reviewer is impressively high-signal: it has already caught several real bugs before they make it to customers, which is a valuable addition to our developer workflow." At Ramp, Head of Engineering Nik Koblov credited the automatic comments with catching subtle errors before they become bugs.

**Is it intrusive?**
Brian Michel of The Browser Company said that it "strikes a good balance between showing problems and not being annoying," and that it lets him iterate faster.

**What figures did the case study report on developer response?**
The AI-generated comments had a 96% positive feedback rate, and developers implemented 67% of the suggested changes.